"How should my scheduling tool prove to Zoom that it is allowed in, and which permissions should it ask for?" A backend engineer at a tutoring company brings this question to Claude with the partner-built Zoom plugin installed, a plugin from Anthropic's knowledge-work-plugins repository.

The plugin's Query Routing Playbook, a reference file of the `zoom-general` routing skill, matches signals in a query to specialized skills. When the signal is "OAuth, scopes, S2S, token strategy", the route is `zoom-oauth`. The stated reason is "Authentication and authorization design", which is exactly what the engineer is asking about.

The playbook's sequencing places this skill early: `zoom-general` comes first for triage and architecture, and `zoom-oauth` is added second if any protected resource access is required.